A recipe site's maintainer stored one GitHub login for his agent's tools and assumed that it was the only GitHub secret to supply. Now that he also wants the site's code mounted, he wonders whether a second spot needs filling.

It does. A Claude Managed Agents session that uses GitHub this way has two credentials in two places. The credential for the GitHub MCP server, the tool server declared on the agent, is held in a vault, a credential store attached through `vault_ids:`. The token for the mounted code is the `authorization_token` field of the `github_repository` resource. One Ruby SDK call carries both:

```ruby
session = client.beta.sessions.create(
  agent: agent.id,
  environment_id: environment.id,
  async_tools: {type: "enabled"},
  vault_ids: [vault.id],
  resources: [
    {
      type: "github_repository",
      url: "https://github.com/org/repo",
      mount_path: "/workspace/repo",
      authorization_token: "ghp_your_github_token"
    }
  ]
)
```

The agent definition declares the MCP server without any auth.